Suppose a task depends on a sales schema that is stored among dozens of other reference files. If they are all packaged in one Agent Skill, a directory of expertise that Claude uses on Claude Platform, Claude brings the sales schema into context and leaves the others unread on the filesystem, where their token cost is zero. This task-by-task selection of files is called on-demand file access.